Consider a Claude API prompt in which reference documents should stay cached for an hour and recent conversation for 5 minutes. Both durations are allowed in a single request, but only in one order. The documents, marked with `"ttl": "1h"` in `cache_control`, have to sit earlier in the prompt than anything marked with the 5-minute lifetime. There may be several 1-hour breakpoints before the closing 5-minute one. This longer-before-shorter constraint governs mixing TTLs, or cache lifetimes, in Claude prompt caching.